An expected nightly file did not show up on a retailer's Files.com site, and the support engineer on duty wants to look at the site's automations, its remote servers and its recent activity records. He asks whether he can pull any of that up through Claude.

The Files.com MCP connector, offered in the Claude marketplace to bring a Files.com site into Claude, includes tools in each of those areas. Find_Automation and List_Automation cover automations. Find_Remote_Server covers remote servers. Two tools list logs: List_Action_Log and List_Api_Request_Log. With these, the engineer could start from List_Automation, narrow to one entry with Find_Automation, and then check the action log and API request log. The connector relies on his account's existing Files.com permissions and access controls.